**Two inactive tools in a freshly opened repository**

Noor joined a new team and opened its repository. Two of the outside tools she expected in Claude Code weren't active, and each showed a different symbol.

Both are MCP servers, which add tools to Claude Code through the Model Context Protocol. Running `claude mcp list` gave her these statuses:

```text
⏸ Pending approval (run `claude` here and approve when asked)
⊘ Disabled for this project (re-enable via /mcp)
```

The first marks a project-scoped server, the kind shared through `.mcp.json` in the project root, that Noor hasn't approved yet. She runs `claude` in that directory and approves it when asked. The second marks a server turned off for this project by the project's `disabledMcpServers` list. To turn it back on, she uses the `/mcp` command inside a `claude` session.